The **Anthropic managed** card in the Claude Console is for workspaces that use Anthropic-managed storage, which is storage run by Anthropic. Claude models that require 30-day data retention use this card by default. A workspace on it isn't on Enterprise Frontier Safeguards (EFS, in beta), since Anthropic stores encrypted copies of that workspace's prompts and responses.